**Making a system instruction temporary**

An instruction that should stop applying once the next user message arrives can be placed directly in the `messages` list of a Claude API request. Two fields mark it: `"role": "system"` and `"clear_at": "next_user_message"`. In the Python SDK:

```python
messages.append(
    {
        "role": "system",
        "content": "Tell the user briefly what you're working on, then continue.",
        "clear_at": "next_user_message",
    }
)
```

This entry is a turn-scoped system message. The feature is in beta, and Anthropic's example of reminding a quiet agent turns it on by listing `mid-conversation-system-clear-at-2026-08-21` among the `betas` given to `client.beta.messages.create`.